**Q: I've inherited an old Zoom integration that authenticates with JWT. A colleague says that method is deprecated. Is she right, and what should we move to?**

She is right. The authentication-flows guide in the partner-built Zoom plugin, found in Anthropic's knowledge-work-plugins repository, strikes JWT through in its flow table, labels it legacy and marks it "DEPRECATED". Its instruction is to migrate to S2S OAuth, short for Server-to-Server OAuth.

Like JWT, Server-to-Server OAuth is listed as needing no user interaction. The guide assigns it to backend automation, bots and integrations. It uses an Account ID, Client ID and Client Secret to obtain an access token that lasts 1 hour.